Event deltas cover one kind of content in Claude Managed Agents (beta): assistant text. They deliver that text in increments while the model is still generating it, on the thread the connection is reading. Three categories are excluded without exception: tool use, tool results, and MCP results. None of these is ever previewed, on the session-level stream or on a session thread stream.